If Claude shows no way to create or upload a skill on a Team or Enterprise plan, ask your organization owner about it. Skills the owner has provisioned remain yours to enable and use in the meantime. There are two likely causes. Your role may lack the Create skills capability, which applies on Enterprise plans with custom roles. Otherwise, the owner may have switched off the setting named User-created skills.